A platform engineer named Tunde has a script that inspects Claude Code's tool calls and prints a structured verdict as JSON. He is unsure how to end the script: when the verdict is a refusal, returning a failure status feels natural.

His script is a Claude Code hook, a command that runs automatically on an event such as `PreToolUse`, which fires before a tool call. For a hook that prints JSON for structured control, exit 0 is the intended code. Claude Code treats exit 0 as success and applies the JSON output fields the hook printed. The action then goes ahead unless those fields block or deny it, so a refusal can travel in the JSON while the process still exits 0.

Hooks that start a background process are an exception to this rule. The JSON must also parse and pass schema validation, or the run becomes a non-blocking error.